A corporate development lead has a pile of findings from the legal review of a company her employer may buy. The chief executive wants the main points, while the lawyers and analysts doing the work need something they can act on.

The Corporate Legal plugin, available in the Claude marketplace, includes deal-team-summary for this situation. According to the listing, the component aggregates diligence findings, the results of investigating a deal target, into a deal team briefing "at the right altitude for the audience". In practice that means an executive summary for leadership and a working summary for the team. The listing says it is meant for requests such as "brief the deal team". Her chief executive is the audience for the executive summary, and the lawyers and analysts are the audience for the working summary.